**Questions about testing and monitoring session stores in the Claude Agent SDK for Python**

*Why does installing `claude-agent-sdk` not provide the S3, Redis or Postgres store?*
Those `SessionStore` adapters, which mirror transcripts to an external backend, live in the repository's `examples/` directory instead of `src/`. That placement keeps heavyweight optional dependencies out of the SDK package.

*Are they tested at all?*
Yes. The SDK's test suite imports and exercises them as proof that the `SessionStore` protocol works beyond the in-memory default. All three pass the full conformance suite of 13 contracts. They remain reference code and are not maintained for production.

*How do I run those tests?*
Install the `dev` and `examples` groups, then point pytest at the three files:

```bash
pip install -e '.[dev,examples]'
pytest tests/test_example_s3_session_store.py \
       tests/test_example_redis_session_store.py \
       tests/test_example_postgres_session_store.py -v
```

*Why were my tests skipped?*
There are two causes. The tests call `importorskip`, so they skip when the `[examples]` group is not installed, which leaves default CI unaffected. Separately, the live end-to-end suites for S3, Redis and Postgres skip until the corresponding `SESSION_STORE_*` environment variables are set.

*Which backends can I test without a server?*
S3 is mocked in-process by `moto` and Redis by `fakeredis`. Postgres has no mock and is tested live only.

*What happens in production when the backend rejects a write?*
The conversation continues. A failure in `append()`, the method that writes to the store, is logged and emits a `MirrorErrorMessage`, and it never blocks the conversation. The mirrored transcript can therefore be missing entries while the agent appears healthy, so production deployments should monitor for `MirrorErrorMessage`.